A Company Research Document of 6,000-8,000 words, covering a company's business, management, competitive position, industry and risks, can be produced from just a company name or ticker symbol, since nothing else has to be completed first. That document is the deliverable of Task 1, Company Research, in the initiating-coverage skill. Anthropic publishes the skill on GitHub in anthropics/financial-services, within the equity-research vertical plugin.